**Q: We've had Zero Data Retention for Claude Code for a while. I figured the unified HIPAA configuration simply layers on top of it. Correct?**

That's mistaken, and it's worth knowing before your Primary Owner clicks **Apply**. If your organization has Zero Data Retention for Claude Code, applying the unified HIPAA configuration also ends Zero Data Retention, and you can't undo this. The unified HIPAA configuration is the Claude Enterprise setting for organizations that handle protected health information and have a Business Associate Agreement with Anthropic, and applying it can't be undone either. Anthropic turns Zero Data Retention off automatically, usually about an hour after the configuration is applied.